Inventory records at a furniture retailer changed overnight, and nobody remembers approving anything. Marta, the administrator of their Claude Desktop on 3P deployment, had locked two tools on the stock plugin's MCP server and left the rest unlisted, assuming that unlisted tools would still prompt.

That assumption does not hold for a plugin's own code. It can call, without approval, any tool that has no lock in `orgPluginSettings`, the key (since version 1.8089.0) that locks tool permissions on plugin-provided MCP servers. Marta adds a lock for the tool:

```json
{ "toolName": "adjust_stock", "permission": "ask" }
```

The object goes in the `tools` array of that server's entry. Both `ask` and `blocked` stop plugins' own calls, except calls to SSH hosts. Hooks follow different rules, and some of them need `allow`, so she reviews the plugin's hooks before tightening anything. App versions too old for the key enforce no locks.